**Changing tools while a session is executing**

Agent configuration updates in Claude Managed Agents, such as new `tools` or `mcp_servers` arrays, are accepted only from a session whose status is `idle`, meaning that the agent is waiting for input. A session that is actively executing must first reach that state. To bring it there, send a `user.interrupt` event with no other events alongside it and hold the update until the status changes. The beta header is `managed-agents-2026-04-01`.